To get a token count for a message request through the beta resources of the Anthropic Rust SDK, a program calls the endpoint `POST /v1/messages/count_tokens`. The awaited result has the type `BetaMessageTokensCount`, the beta counterpart of `MessageTokensCount`. In Rust, the method that makes this request is `client.beta().messages().count_tokens`, and its argument is a `MessageCountTokensParams` value.

```rust
// count_params is a MessageCountTokensParams
client.beta().messages().count_tokens(count_params).await
```